Before moving a screenplay-feedback service from claude-opus-4-5-20251101 to claude-fable-5-2, its developer wants per-request records for both models side by side in one monitoring dashboard. He needs to know whether old and new are both covered.

They are. OpenTelemetry tracing with the Anthropic SDK, a stable feature that emits a span (a record of one operation) for each request, supports these models:

- Fable: claude-fable-5-2, claude-fable-5-1, claude-fable-5
- Mythos: claude-mythos-5-2, claude-mythos-5-1, claude-mythos-5, claude-mythos-preview
- Opus: claude-opus-5-6, claude-opus-5-5, claude-opus-5, claude-opus-4-8, claude-opus-4-7, claude-opus-4-6, claude-opus-4-5-20251101
- Sonnet: claude-sonnet-5-6, claude-sonnet-5-5, claude-sonnet-5, claude-sonnet-4-6
- Haiku: claude-haiku-5-5, claude-haiku-4-5-20251001

Since both of his model IDs are on the list, he can install the latest SDK, register a tracer provider (the OpenTelemetry object that creates spans), and trace requests throughout the migration.